An engineering lead at a hospital supplier is willing to let an AI tool study her ordering application, but she refuses to find a half-rewritten system on Monday that nobody agreed to.

The Code Modernization plugin for Claude Code puts a human decision in front of any building. Its brief is the written plan, laid out phase by phase, and the user approves it. According to the plugin's README, commands never build anything before that approval, which makes the `brief` step a human approval gate.

Once she approves, work can begin small. A pilot is the first small unit built end to end, so that its lessons are written down before the rest is attempted. The README recommends starting with one module or unit as a pilot rather than the whole estate.